**Renaming a registered bucket in the Claude API**

Giving a registered bucket a new name, or removing its name altogether, is possible whatever status the storage is in. In the Claude API's beta, a bucket registered from an organization's own cloud account is called External Storage, and both naming changes go through a POST request to that storage's path. The endpoint is called Update External Storage.

```
POST /v1/organizations/external_storage/{external_storage_id}
```